Ingrid built a Model Context Protocol (MCP) server that reads video project files from an editor's hard drive. It works on her laptop, but the editors she shares it with have neither Node nor Python, and her setup guide runs to two pages.

MCP Bundles (MCPB) remove that setup. An MCPB packages a local stdio server together with its runtime as one `.mcpb` archive, so users install it without setting up Node or Python. It is the path to use when a server must touch the user's machine, whether by reading local files, driving desktop apps or talking to localhost services. In the `mcp-server-dev` plugin, the `build-mcpb` skill does the packaging, and the entry skill `build-mcp-server` hands off to it. Ingrid asks her coding agent, with the skills installed, for help and says the server reads local files.